**A trailing newline that identifies the display mode**

Logs from a Claude Opus 5.5 agent show that the `thinking` blocks introducing tool calls never hold more than a single thinking title. In one cut-off response, the last block holds this string:

```json
"This part of the response was interrupted before it finished.\n"
```

Both observations concern progress updates, Claude's between-tool notes (Claude API beta), and the second is the stand-in block of a response that stopped early. The newline is missing under `"updates"` and `"summarized"`, so the setting in use is thinking `display: "titles"`.